An IT administrator, Gwen, supports a small office with Macs, Linux laptops and Windows PCs. She has to hook a colleague's weather add-on into Claude on each machine and cannot find the settings file on some of them.

Claude for Desktop reads its Model Context Protocol (MCP) server setup from `claude_desktop_config.json`, and the location depends on the operating system:

- macOS: `~/Library/Application Support/Claude/claude_desktop_config.json`
- Linux: `~/.config/Claude/claude_desktop_config.json`
- Windows: `$env:AppData\Claude\claude_desktop_config.json`

Where the file does not exist, Gwen creates it at that path. Any text editor works. With VS Code installed, these commands open it:

```bash
# macOS
code ~/Library/Application\ Support/Claude/claude_desktop_config.json
# Linux
code ~/.config/Claude/claude_desktop_config.json
```

```powershell
# Windows
code $env:AppData\Claude\claude_desktop_config.json
```

She then adds the server under the `mcpServers` key, saves the file and restarts Claude for Desktop.